**Q: I'm away next week. Can I put a Cowork project on hold, and what happens to things scheduled in it?**

You can pause it if your organization deploys Claude Desktop with its own model provider and has turned on the project coordinator. Open the project's settings, choose **Advanced**, and then choose **Pause project**. Claude stops its work in the project, and the project's scheduled tasks and reminders wait. When you choose **Resume**, a one-time task whose time passed more than a day ago is turned off instead of running late. Reminders are handled differently: one that Claude set in a thread still comes, late.